**Laying out AWS files for Claude Desktop on 3P**

An administrator preparing AWS config and credentials files for Claude Desktop on 3P, the third-party inference deployment of the app, should avoid links and use regular files, placing them in a folder of their own. If a `credential_process` program is involved, it should sit somewhere the user has no write access. The folder in question is the **AWS config directory**, set with `inferenceBedrockAwsDir`, a key that Amazon Bedrock Mantle ignores.